**Claude Code as a partner across the project lifecycle**

Writing code is only one of the jobs that Claude Code is built for. It is designed to serve as a coding partner for the whole life of a software project, from the first setup through deployment and ongoing maintenance. That life can be divided into five stages: Discover, Design, Build, Deploy, and Support and Scale. Claude Code can contribute at each one.

Work on a new project begins with the `/init` command. When it runs, Claude Code scans the codebase and notes four kinds of information: how the project is structured, which dependencies it has, which commands it uses, and which coding patterns appear in it. These findings are summarized in a file named `CLAUDE.md`.

The value of `CLAUDE.md` comes from the fact that Claude Code reads it automatically in later conversations. A coding standard, an architectural decision or a project-specific note written there influences every future interaction. As the file records more of a project's patterns and requirements, Claude becomes increasingly effective on that project.

Behind this arrangement is a general principle: Claude Code works best as an effort multiplier. Results improve with the amount of context and structure that the developer supplies. A `CLAUDE.md` file supplies standing context that carries over between conversations, while the relevant files and clear steps that a developer provides for a particular feature supply context and structure for the task at hand.